The `policy` query parameter of `GET /v1/user_profiles/eligibility_lists` is a required string. It carries the policy attestation key that names an eligibility list, such as `efs_edc_20261119`, and the Claude API's beta List Eligibility Lists endpoint answers with that list's versions. When the value names no list, the response contains no versions. Only platforms approved by Anthropic can call the endpoint.

```bash
curl -G https://api.anthropic.com/v1/user_profiles/eligibility_lists \
    -H 'anthropic-version: 2026-10-21' \
    -H 'anthropic-beta: platform-efs-attestation-2026-11-05' \
    -H "Authorization: Bearer $ANTHROPIC_API_KEY" \
    -d 'policy=efs_edc_20261119'
```